One `configs` value can carry several changes for a beta browser toolset driver in Anthropic's Python or TypeScript SDK. Each key is a member (a browser operation), and members that keep their settings are omitted. Here `MyBrowser` is your own driver class, which implements `read_console`. The value enables console reading and disables navigation.

```python
browser = MyBrowser(
    backend, configs={"read_console": {"enabled": True}, "navigate": {"enabled": False}}
)
```

```typescript
const browser = new MyBrowser(backend, {
  configs: { read_console: { enabled: true }, navigate: { enabled: false } }
});
```